**Where's the actual answer inside what `anthropic.messages.create` hands back in Ruby?**

It is in `message.content`, which the Anthropic Ruby SDK returns as a collection of blocks. Each block has a `type`. Loop over the blocks, check that `block.type == :text` (a symbol), and then read `block.text`.

```ruby
anthropic = Anthropic::Client.new

message = anthropic.messages.create(
  max_tokens: 1024,
  messages: [{role: "user", content: "Hello, Claude"}],
  model: :"claude-opus-5-6"
)

message.content.each do |block|
  puts block.text if block.type == :text
end
```

This request names the model with the symbol `:"claude-opus-5-6"`. The SDK also provides the constant `Anthropic::Model::CLAUDE_OPUS_5_6`, which you can pass as `model` in place of the symbol.